**Which batch results still have a turn to finish?**

After a Message Batch ends on the Claude API, code that uses Resumable Messages (beta) has to pick out the paused turns. Go through each `succeeded` result and make two checks on its message. First, see whether `stop_details` includes `resumption`. Second, see whether its `type` equals `available`. Passing both means the request paused, and the value for continuing it is in `token`. Field names vary by SDK: Java and PHP use `stopDetails`, while C# and Go use `StopDetails`, `Resumption` and `Token`.